**Who hears about it when a tool fails**

When something goes wrong inside a tool, Anthropic's Claude SDKs do not count it as a failure of the SDK itself. The model is the one that gets told. Under the SDKs' shared rules, written in the anthropic-sdk-rust CLAUDE.md, the tool runner reports the problem back as a tool result marked `is_error`.